One round trip is enough for Claude to look something up online or run code on behalf of an Apple app, since that work happens on Anthropic's infrastructure and the device executes nothing. Searching and fetching can be capped with `maxUses` or filtered by `domains` (`.allowing([...])` or `.blocking([...])`), and both arguments are optional. The beta Swift package Claude for Foundation Models, built for the OS 27 betas, names these server tools `.webSearch`, `.webFetch` and `.codeExecution`, and enables them through `serverTools:`:

```swift
ClaudeLanguageModel(name: .sonnet5, auth: auth, serverTools: [.webSearch(maxUses: 5)])
```